**How an edited first message is reported**

Changing the opening user message and then replaying a thinking block produced after it breaks the block's binding on models with preserved thinking, including Claude Opus 5.5. The `drop_block_probe.py` self-test makes this edit deliberately, under the `thinking-binding-controls-2026-08-01` beta. In its default mode the expected outcome is a dropped block, reported in up to two places. On the Claude API, a diagnosis header identifies the edit as `pattern=first_message_rewritten`. In the response's `input_transformations` array, a single entry appears, carrying `reason: "prefix_binding_mismatch"` and this type:

```text
{"type": "thinking_dropped", ...}
```